**Sort order for Claude Tag bundle targets?**

Newest first, ordered by `created_at`. That applies to the beta List Bundle Targets endpoint of the Claude API, `GET /v1/organizations/claude_tag/bundles/{bundle_id}/targets`, which returns the organization-owned Slack channels and Slack workspaces a Claude Tag Bundle is attached to. Each of those entries is a Bundle Target. On the first page, the first item in the `data` array has the most recent `created_at` timestamp, and older targets follow. To reach the oldest ones in a long list, keep following the `next_page` cursor until it comes back null.